The marker file `.anthropic-memory-store` links a store directory to its memory store in self-hosted Claude Managed Agents sandboxes (beta). Every store directory has one, and it has to stay where it is, unmodified. When the marker is gone or altered while other files remain in the directory, two things stop: the worker no longer syncs that directory, and it leaves the directory in place when it finishes with the session.